**Q: Where does Claude for Manufacturing get the list of suppliers to ask for a quote?**

Step 8 of the plugin's `supplier-quote-request` skill builds the candidate list from three sources:

1. The `### Approved suppliers` table in `## Plant context`, which is captured when the `onboarding` skill runs. Its columns are Commodity | Approved | Notes.
2. ERP vendor records from NetSuite, Infor M3 or the vendor export. These supply names, contacts and any vendor whose category fits the commodity.
3. The incumbent, meaning the supplier on the current purchase orders, which is included for comparison.

The first two sources carry different weight. A vendor that appears in the ERP records but not on the approved table is listed as "not confirmed approved".